Which organization should own an app whose users will log in with their Claude identity? It has to be an organization on the first-party Claude API, not one on Claude Platform on AWS, because signing in with Claude (beta) isn't currently offered on the AWS-billed platform. A team reviewing beta dependencies should note two more names while it is checking: linked billing (beta) and workload authorization grants (beta) are also not available on Claude Platform on AWS.